**Q: We built an agent on the Claude Platform. Can Anthropic host it so we don't have to?**

Yes, through Claude Managed Agents. It lets a team take any agent it builds on the Claude Platform, Anthropic's API for custom applications, and have Anthropic run it as a hosted service. Long-running sessions, scoped permissions and the audit trail are handled for the team.

In legal settings, Anthropic's guide for the legal industry lists platform and legal engineering teams as the primary users. Its example is a Contract Review agent that might handle NDA (non-disclosure agreement) triage across thousands of incoming agreements.